A header named `Secret-Header` or a query parameter named `secret_query_param` is not a documented part of a Claude API request, yet Java code can still send it. Check first that the data is trusted, since such a value can replace one that the client sets, a header for example. In the Anthropic Java SDK, the params builder then takes the name and value through `putAdditionalHeader()` or `putAdditionalQueryParam()`, and `_additionalHeaders()` or `_additionalQueryParams()` reads them from the built object. Here `params` is an existing `MessageCreateParams`:

```java
MessageCreateParams extended = params.toBuilder()
    .putAdditionalHeader("Secret-Header", "42")
    .putAdditionalQueryParam("secret_query_param", "42")
    .build();
```